A tab that could not be built and a tab that is empty are two different things, and an overnight production run has to keep them apart. If the folder of scheduled exports is unavailable, Claude's instructions are to proceed on connectors alone and list, by name, each tab left unbuilt, without ever treating one of them as empty. That fallback belongs to the `morning-plant-pulse` skill of Claude for Manufacturing, an Anthropic plugin published as a reference implementation and not actively maintained.